An incoming email that ends up archived and labeled "spam" without any notification has followed the spam branch of a listener, an event-driven TypeScript script, in the email-agent demo of Anthropic's claude-agent-sdk-demos repository. After Claude classifies the email as `"spam"`, the handler calls `context.archiveEmail(email.messageId)` and then `context.addLabel(email.messageId, "spam")`. An early `return` follows, which skips the starring, label suggestion and `context.notify` code. The example listener with this behavior is `smart_classifier`.